**Four commands and three agents for RevenueCat work**

Four slash commands and three agents make up the toolset for working with a RevenueCat in-app purchase backend from Claude Code. Viewing project status, setting up an app, creating a product, and fetching public SDK keys are handled by `/rc:status`, `/rc:create-app`, `/rc:create-product`, and `/rc:apikey` respectively. For more involved tasks there are the specialized Project Bootstrap, Troubleshooting, and Paywall Builder agents. All seven ship in the RevenueCat plugin for Claude Code.